Marguerite inherited a shell script from a colleague who left her research lab. It is meant to remove finished memory stores on Amazon Bedrock, but the two header lines were left as `TODO`, and she doesn't know what values belong there.

The call in question is the Claude API's beta Delete a Memory Store endpoint on Amazon Bedrock, `DELETE /anthropic/v1/memory_stores/{memory_store_id}`. Anthropic's example request for it sets the version header to `2026-10-21` and the beta header to `managed-agents-2026-04-01`. In curl the two lines read:

```bash
-H 'anthropic-version: 2026-10-21' \
-H 'anthropic-beta: managed-agents-2026-04-01'
```

Both headers are optional on this endpoint, and copying these values makes her script match the example. Before running it, Marguerite checks the list of store IDs, because a deleted store can't be brought back.